**Q: Messages and skills are created with `New` in the Anthropic Go SDK, so I tried `client.Files.New` to upload a file. Why isn't it there?**

The `Files` service names this operation differently. A file is uploaded with `client.Files.Upload`, which sends POST /v1/files. The method takes a `context.Context` and an `anthropic.FileUploadParams`, and it returns `(*anthropic.FileMetadata, error)`. The result type is the file's metadata record, the same type that `client.Files.GetMetadata` returns.

```go
client.Files.Upload(ctx context.Context, params anthropic.FileUploadParams) (*anthropic.FileMetadata, error)
```

A call looks like this:

```go
// params is an anthropic.FileUploadParams
meta, err := client.Files.Upload(ctx, params)
if err != nil {
	return err
}
// meta is an *anthropic.FileMetadata
```